**Preventing failed Auto mode turns on older app versions**

Turns in Auto mode can fail on outdated copies of Claude Desktop once Claude Code's built-in safety check is gone, from February 16, 2027, at 18:00 UTC. An administrator of a deployment on Amazon Bedrock Mantle avoids this by updating ahead of that date, in order. Any SSH hosts where the organization installs Claude Code itself come first, and then every device moves to Claude Desktop 19.9903.1 or later.